A museum's IT team removed its earlier link between Claude and the collections database and is now setting it up again. Running `kubectl create namespace mcp-tunnel` returns `AlreadyExists`, and the engineer wonders whether she can ignore it.

For an MCP tunnel install in Claude Enterprise, the answer depends on what the removed install left behind. She checks with this command:

```bash
kubectl -n mcp-tunnel get secrets
```

The error is harmless only when the list shows no Secret of the old install from before the connect token step. Leftovers matter because setup keeps a certificate authority (CA) that it finds in the namespace.

If an old Secret appears, she chooses another install name containing `mcp-tunnel` and repeats the step, creating the namespace and the `tunnel-connect` Secret under that name. If her first attempt created `tunnel-connect` in the old namespace, she deletes that Secret.